**How should the interface of my embedded Zoom webinar differ between audience members and the people presenting?**

Adjust it by role, as the Zoom plugin's Meeting SDK webinars reference recommends. An `attendee` can't send video, so hide the video controls. Show attendees the Q&A panel and the raise-hand button, and disable their unmute button until they are promoted. A `panelist` or `host` gets full controls.

```javascript
function setupUI(role) {
  if (role === 'attendee') {
    // Hide video controls (can't send video)
    hideElement('#videoControls');

    // Show Q&A and raise hand
    showElement('#qaPanel');
    showElement('#raiseHandButton');

    // Disable unmute (until promoted)
    disableElement('#unmuteButton');
  } else if (role === 'panelist' || role === 'host') {
    // Full controls
    showAllControls();
  }
}
```